**I lead an MCP Working Group and we're deadlocked. What do I need to prepare to hand this upward, and how long until we hear back?**

The escalation path in SEP-2149, the Final Model Context Protocol group governance proposal created 2025-01-15, begins with you as Lead. First, document three things: the decision at issue, the options considered and the points of disagreement. Then present the escalation to the Core Maintainer group with a clear ask, so it is plain what you need from them. Escalations should receive an initial response within 5 business days. That figure is the timeline for the first response, not a stated deadline for final resolution.